**Q: Columns in `designs.csv` from binder-gauntlet? And what is `pose_agreement` measuring?**

In a Binder Gauntlet run, as documented in Anthropic's anthropics/life-sciences repository, `designs.csv` has one row for each miniprotein binder design. The first columns are `id, sequence, length, generator, site`. After those comes a `<predictor>_interface_confidence` column for each structure predictor, followed by `pose_agreement`, `cluster` and `notes`. The `pose_agreement` value is the DockQ between the design model and each predictor's refold of the complex, or the mean of those values. The `cluster` column holds the design's structural-cluster label, which comes from clustering the surviving candidates by backbone shape.